**Q: I keep seeing "datapack-builder" mentioned alongside Anthropic's finance tools. What does it actually do?**

It is a skill in the Investment Banking plugin, which lives in Anthropic's GitHub repository anthropics/financial-services. Its job is to build standardized financial data packs for private equity, investment banking and asset management. It draws on several kinds of input: CIMs (Confidential Information Memorandums), offering memorandums, SEC filings, web search or MCP servers. From those it extracts the financial data, normalizes and standardizes it, and produces an Excel workbook that is ready for investment committee review. The skill's description says these workbooks have a consistent structure, proper formatting and documented assumptions.